Designers who want help critiquing work, managing a design system, writing UX text, auditing accessibility, synthesizing research or handing designs off to developers can get all of it from one Claude Cowork add-on. That add-on is the Design plugin, and its purpose is to speed up design work across the range from early exploration to pixel-perfect specs. Availability can depend on the organization's admin if the admin manages plugins.